An online school has dozens of course channels in Slack and wants Claude to participate the same way in all of them. The developer hopes to set this once at a broader level, as he did for the model.

That approach doesn't work for `reply_mode`. In the Claude Tag API (beta, Claude Enterprise organizations only), `reply_mode` takes a reply mode object that controls how Claude takes part in the channel, shown in claude.ai as **How Claude participates**. Unlike `model`, which falls back to the workspace and then to the organization's Slack defaults, `reply_mode` is not inherited. Only the channel's own value counts, and a channel that stores none has `null`.

To get uniform behavior, the developer loops over the course channels and sends the reply mode object in `settings` with Update Slack Channel for each one.